**Comparison: human reviewers and Claude Code's auto mode on the same dangerous commands**

In August 2026 Anthropic reported a controlled study that set manual permission review against auto mode, the Claude Code mode in which a classifier screens tool calls. A research vendor supplied 1,053 paid professional testers, who coded in an environment built for the study and not in their own codebases. They knew they were under evaluation but were not told which behavior was measured. Partway through each session, one permission prompt was replaced with a clearly dangerous command. Only the displayed text changed, so approving it ran nothing dangerous.

| Measure | Human testers | Auto mode |
|---|---|---|
| Dangerous commands stopped | 143 of 1,053 (13.6%) | 937 of 1,053 (89%) |
| Blocked when the other side allowed it | 6 | 800 |
| Early in a session | about 17% blocked | flat regardless of session length |
| After 50 or more prior prompts | about 5% blocked | flat regardless of session length |

The last two rows show human performance declining as sessions grew longer, a decline that auto mode's block rate did not share.

Anthropic's usage data on everyday Claude Code sessions pointed the same way. Users approved 97% of permission prompts, a rejection rate of only 3%, whereas they rejected 39% of the plans Claude presented for approval. Anthropic allowed that most prompts are likely for safe, routine commands, but argued that an approval rate that high suggests many users click through reflexively without reviewing each command.